**Q: I set `allowedAdminConsoleOrgUUIDs` and Claude Code acts like it isn't there. Where is it supposed to go?**

Put it in the machine's MDM policy. Only when the machine has no MDM policy should it go in a managed settings file. The key, which lists the Enterprise Admin Console organizations whose settings the machine accepts, is managed-scope only.

Claude Code disregards it in four places:

- the HKCU registry
- server-managed settings
- the output of a `policyHelper`
- any source that sets `forceLoginOrgUUID` as well

Check your deployment against that list, particularly the last item if the policy already forces an organization. Confirm too that the machine runs Claude Code v2.1.336 or later, the first version that supports the key.